An organization on zero data retention can switch retention of safeguards data for an Anthropic Workspace on or off from Terraform. Moving to `external` switches it on, and choosing `none` switches it off while also detaching the External Storage attached to that field. A move to `internal` is the exception, since such an organization has to make it in the Console. The argument that carries these values is `safeguards_storage`, within `inference_data_privacy` on the Anthropic provider's `anthropic_beta_workspace` resource.